**Custom UI in the zoom-meeting-sdk-windows skill**

The zoom-meeting-sdk-windows skill, from the partner-built Zoom plugin in Anthropic's knowledge-work-plugins repository, sets out a reading path for building a Custom UI meeting app with the Zoom Windows Meeting SDK. It says the developer chooses between an SDK-rendered and a self-rendered approach, a decision covered in `concepts/custom-ui-vs-raw-data.md`. The developer also implements 13 Custom UI virtual methods, which are listed in `references/interface-methods.md`.